Subscribing to audio in a Zoom Video SDK for Linux bot takes two calls in order, as shown by the video-sdk/linux skill of the Zoom plugin (anthropics/knowledge-work-plugins): `startAudio()` first, `subscribe()` second. Both are made on an `IZoomVideoSDKAudioHelper*` obtained from the SDK object with `getAudioHelper()`, and both are guarded by a check that the helper is not null. The skill places this sequence in the delegate callback `onSessionJoin()`.

```cpp
IZoomVideoSDKAudioHelper* audioHelper = video_sdk_obj->getAudioHelper();
if (audioHelper) {
    audioHelper->startAudio();
    audioHelper->subscribe();
}
```